**Checking model and cloud coverage before committing**

A property-management company wants Claude to look up maintenance tickets through a remote tool server. Some customers are served through the Claude API, others through Claude Platform on AWS, and others through Claude Models on Google Cloud (Anthropic managed). The architect worries about needing a separate home-built client for some of those platforms, or about being locked to one model.

The MCP connector fits, because it connects Claude to remote Model Context Protocol (MCP) servers without a separate MCP client. On all three of those platforms it is available for all models, through both the Messages API and Claude Managed Agents. Its status is beta on every model.

For the Messages API, the architect sends `mcp_servers` plus a matching `mcp_toolset` in `tools` on each request, with a beta header such as `mcp-client-2026-11-21`. For Managed Agents, the servers are declared on the agent.